A developer at a software company has a server whose only job is to wake up every Friday evening and kick off an agent that scans the company's systems. The server needs patching, and when a week gets skipped nobody can easily see what ran.

Claude Managed Agents, which is in beta, covers this case with a scheduled deployment. A scheduled deployment lets an agent start sessions autonomously on a recurring cron schedule, so the agent completes tasks on a predictable cadence without an outside trigger. A session here is one run of the agent's work. The developer creates and manages the deployment with the Deployments API, which is part of the Claude API, and uses the same API to inspect the run history. The weekly scan becomes a deployment with a Friday cron expression, and the trigger server is no longer needed to start it.